Ingrid has to hand a stuck ticket from a veterinary clinic to her manager, who has not seen the thread. She needs a note that states the problem, the background and the request.

The customer-support plugin in Anthropic's knowledge-work-plugins repository supplies an escalation format in its `/draft-response` skill:

```
ESCALATION: [Customer Name] — [One-line summary]

Urgency: [Critical / High / Medium]
Customer impact: [What's broken for them]
History: [Brief background — 2-3 sentences]
What I've tried: [Actions taken so far]
What I need: [Specific help or decision needed]
Deadline: [When this needs to be resolved by]
```

The opening line names the customer and summarizes the case. Ingrid chooses Critical, High or Medium for urgency, keeps the history to 2-3 sentences, and lists the actions taken so far. She then names the specific help or decision that she needs and when it must be resolved.